**`blockedMarketplaces`**

`blockedMarketplaces` is the Claude Code managed setting that lists marketplace sources plugins may not come from, a source being the git repository, URL, or local path a plugin catalog is fetched from. Claude Code checks it before the `strictKnownMarketplaces` allowlist. Its reach is limited to what it matches: a marketplace already registered from a source that the blocklist doesn't match remains unblocked.